The Enterprise Admin Console, Anthropic's hosted configuration service for Claude Desktop 3P, splits traffic into two connections. Users sign in to Claude Desktop with their work account, and the app downloads the settings that apply to them. Every model request then goes to the organization's inference provider, so prompts, responses, and files go to that provider. Anthropic holds the organization's user list and the settings that administrators save.